**Do `/build-dashboard` dashboards fetch their numbers from an API each time someone opens them?**

No. In dashboards made by the `/build-dashboard` skill of Anthropic's Data Analyst plugin (anthropics/knowledge-work-plugins), all data is embedded directly in the HTML as JavaScript variables, so no external data fetches are required. The charting library is a separate matter: the skill uses Chart.js for all charts and includes it via CDN.

The JavaScript also supplies the interactivity. Filter dropdowns update all charts and tables simultaneously, table columns are sortable, and charts show hover tooltips. Numbers are formatted with commas, as currency or as percentages.